After many rounds of tool calls and results, a Go developer may prefer to carry a summary forward in place of the full history. The beta tool runner in the Claude API's Go SDK makes that replacement with a single method, `CompactBeforeNextTurn(anthropic.BetaCompactionConfigUnionParam{})`. One setup step is required: the `Betas` field has to include `anthropic.AnthropicBetaCompact2026_09_04`.